Whether a setting should cover all of a Model Context Protocol (MCP) server's tools or just one, the options to write are identical in the MCP connector, a beta feature of the Claude Messages API. Both levels accept the booleans `enabled` and `defer_loading`:

```json
{
  "type": "mcp_toolset",
  "mcp_server_name": "example-mcp",
  "default_config": {"enabled": true, "defer_loading": false},
  "configs": {
    "specific_tool_name": {"enabled": true, "defer_loading": true}
  }
}
```

All tools are enabled here, and only `specific_tool_name` has its description held back initially. The toolset-wide location is `default_config`, and the single-tool location is an entry in `configs`.